# Five questions to ask an observability vendor before sending it Claude API traces

The Claude API exports OpenTelemetry traces to a *destination*: a configuration naming a platform's OTLP (OpenTelemetry Protocol) endpoint and how to authenticate there. A vendor's answers to these questions map onto the Claude Console form.

**1. Do you accept protobuf over OTLP/HTTP at an HTTPS URL on port 443?**
This is required. The URL must use a hostname rather than an IP address, and you need credentials such as an API key.

**2. Are you in the Console's Provider list?**
For a listed platform, the Console asks for that platform's details, such as an API key, instead of **OTLP endpoint URL**, **Request headers**, and **Traces endpoint URL**. An unlisted platform uses **Custom**. **Name** is optional either way.

**3. At which URL do you receive traces?**
By default the API adds `/v1/traces` to the base URL, so don't type that suffix. A prefix is fine, as in `https://gateway.example.com/otlp`. For any other location, such as `https://gateway.example.com/custom/traces`, put the full URL in **Traces endpoint URL**, on the same host as the base URL.

**4. How large a span do you accept?**
The answer guides **Maximum content size in MB**, an optional cap on the content in each span. It sits under **Advanced** in the **Traces** section when **Span content** is **Full content**. The Console prefills it from the **Provider**, and leaving it blank sends as much as the API allows.

**5. What are your retention and access controls?**
Once a destination is added, Anthropic sends traces of your organization's Claude Platform activity there, in accordance with your provider terms and access controls. The vendor then holds the delivered data outside Anthropic, under its own controls.